**Q: In claude-code-action I can leave `.js` off my import paths, yes? Anything else I should match in style?**

Yes. The anthropics/claude-code-action repository sets `moduleResolution: "bundler"`, so imports don't need `.js` extensions.

Another convention in its CLAUDE.md applies to network code: calls to the GitHub API should use the retry logic in `src/utils/retry.ts`. It is also useful to know where the MCP servers end up. They are installed automatically at runtime into `~/.claude/mcp/github-{type}-server/`, where `{type}` stands for the type of server. The runtime is Bun rather than Node, so tests run with `bun test`.